"Which reasoning mode should I pick?" asks a developer starting a cut-list optimizer for a carpentry workshop. The Claude model chosen for the project accepts both a fixed reasoning allowance and a mode with no allowance, and the developer likes the idea of typing in a number.

On Claude Platform the default answer is adaptive thinking, and that includes any model that accepts both modes. Control over depth and cost on those models comes from the effort setting.

The fixed allowance is extended thinking (`thinking.type: "enabled"` with `budget_tokens`), which is deprecated. It remains for two cases: a model that rejects adaptive thinking, and existing code that sets a thinking budget until it can be migrated. A new cut-list tool on a model that accepts adaptive thinking fits neither case. Claude 4.7 and later models reject extended thinking with a 400 error.